**Who can make the update block stick**

The owner of a parks department's organization in Claude for Government has been told that central IT now distributes Claude Desktop versions to Mac and Windows devices. She wants self-updating switched off in a way that nobody can casually reverse.

The setting is **Block automatic updates** on the Config page. As an organization owner she can turn it on for her own organization, but she can't lock it. She should ask a tenant administrator to turn it on and lock it, because the lock ensures that no level below the tenant administrator's can turn updates back on.

The Config page is one of two required places. Each macOS or Windows device that should stop updating also needs `disableAutoUpdates` set to `true` beside `bootstrapUrl` in its configuration profile. A change applies after the app restarts.